A hotel group's IT portal lets staff paste a session ID to open a Claude Code conversation, and it shows "Check your ID for formatting mistakes" on every failure. That advice fits only one status code. The Compliance API endpoint for transcripts of sessions run on users' machines, `GET /v1/compliance/apps/sessions/local/{session_id}/messages` (Claude Enterprise organizations only), reports a malformed session ID as 400 Bad Request.

A 404 Not Found has four possible causes:

- Every call in the session has aged out of the retention period.
- The session sits in an organization that the Compliance Access Key cannot read.
- No such session exists.
- Zero data retention is in effect for the session.

The portal should keep its formatting hint for the malformed-ID 400 and word the 404 message neutrally, for example "This transcript is unavailable," because the status code alone does not single out one cause.